**I was hoping for a lookup table: summarizers are non-promptable, coding tools are promptable, and so on. Can I classify by product category?**

Category isn't enough. On Claude Platform, support assistants, domain or company-data assistants, meeting recaps, shopping assistants, and document or podcast summarizers can each be promptable or non-promptable, and small product decisions change the answer. A summarizer is non-promptable if it summarizes whatever the end customer links to and nothing else. It is promptable if Claude follows instructions that the customer put in the file or episode.

The published examples are typical versions of each product, and yours might work differently. Classify it by what your end customers can do.